A meeting's first status in the partner-built Zoom plugin's REST + webhooks example depends on how the application learned about it. Creation through the REST endpoint records `scheduled` with a participant count of zero. A webhook event arriving for an ID with no existing record starts the entry as `unknown` instead. Both routes read or write the same shared state, declared once as `meetingStore`.

```js
const meetingStore = new Map();
```